Sofia, a founder with a marketing background, keeps being surprised by AI. It handles one hard-looking task well and then stumbles on something that seemed easy. She is about to decide which AI features go on her roadmap and does not want to plan around guesswork.

The How AI works module of AI Fluency for Builders, a Claude Academy course, is a single lesson meant to build a working mental model of what generative AI can and can't do reliably. It shows how large language models like Claude are built, the developments that made them possible, and where they predictably fall short. The aim is for a builder to identify what current AI does well and where it reliably falls short, and to understand why those limits matter for what to build. Sofia can use it to set clear-eyed expectations for each roadmap item.